An architecture firm is moving offices next month, and its public network address will change. Beatriz, the network administrator, wants to see which addresses her Anthropic organization has on its permitted list and to revise that list from her migration script.

The Anthropic TypeScript SDK exposes this as the organization's IP allowlist, a beta resource at `client.beta.organization.ipAllowlist`. It has two methods. `retrieve` reads the allowlist and `update` changes it. Neither takes an ID argument, and both return `BetaIPAllowlist`.

```ts
// client: the SDK client; params: the request parameters
// GET /v1/organizations/ip_allowlist
const allowlist = await client.beta.organization.ipAllowlist.retrieve({ ...params });

// POST /v1/organizations/ip_allowlist
const updated = await client.beta.organization.ipAllowlist.update({ ...params });
```

Beatriz reads the current allowlist first and saves the result with her migration notes, then calls `update` on moving day. The property is spelled `ipAllowlist`, while the URL segment is `ip_allowlist`.